**Decision guide: does Adspirer Social Ads cover the job?**

Adspirer Social Ads is an agent for Claude that handles advertising on Meta Ads (Facebook and Instagram) and TikTok Ads. Each question below matches a need against what its Claude marketplace listing claims.

**Is audience targeting the main task?** The listing says Adspirer builds targeting and goes on refining it, using three methods: lookalike audiences, custom audiences and retargeting.

**Are ads wearing out?** Adspirer is described as testing ad creative and catching creative fatigue "before it costs you." It both writes and refreshes ad copy and primary text.

**Do budgets need steady attention?** Bids and bid strategies are within its stated scope. So is pacing, which the listing describes as keeping spend on course so budgets land where the user wants them. Adspirer also shifts money toward what is converting.

**Will a person still be consulted?** According to the listing, Adspirer flags anything that requires a human decision.

**Must results be compared across platforms?** Its cross-platform reports include spend, frequency, click-through rate (CTR), cost per click (CPC), cost per thousand impressions (CPM), cost per acquisition (CPA) and return on ad spend (ROAS). Funnel analysis covers the path that starts at an impression and ends at a purchase.

**Is more than one brand involved?** Agencies are an intended audience alongside in-house teams. One user can manage multiple brands and client ad accounts in a single place, switch among accounts in conversation, and produce pay-per-click (PPC) and paid media reports for all of them.